The AI-native SDLC playbook on Claude Academy walks through several best practices from Anthropic's Applied AI team. They concern integrating Claude across each stage of the software development lifecycle (SDLC), with the goals of accelerating development and making processes run faster. The practices are inspired by the work that Anthropic has done with its customers.